**I shrink screenshots before sending them to Claude. Do I have to tell the API my real screen size?**

*First project with the computer use tool, and I'm worried Claude won't know where things really are.*

You don't, and with `computer_toolset_20260801` you can't, because the toolset has no display dimension inputs. Claude reports positions in the pixel grid of the full-display screenshots it was given, so translating them is your application's job.

When the screen exceeds your model's image limit, do three things: resize every screenshot before returning it, remember the scale factor, and convert each coordinate back before acting. With a factor of 0.5, a click Claude requests at (400, 300) belongs at (800, 600) on the real screen. Those steps in your code are the whole solution.